**Can I park a half-finished turn in a queue and pick it up whenever a worker is free?**

*My plan is to save the token in our job table and treat it as permanent.*

Don't treat it as permanent. In Resumable Messages, a Claude API beta, the resumption token that continues a turn has a limited lifetime, and limits apply to its size as well. Plan both your queue delay and your storage column around them.

A resuming request with an expired token gets a 400 `invalid_request_error` with `resumption_token_unusable` in `error.details.error_code`, and the API doesn't restart the turn for you. You then continue without a token, for example by starting the turn again. Store the value intact, because a malformed token returns `resumption_token_invalid` and must be sent unchanged.